**What "one idea per round" counts**

"One idea per round" counts hypotheses, not files or lines. In eval hill-climbing on a Claude-powered app, each round tests a single explanation of why cases are failing. The patch that acts on this explanation is free to touch several places in the codebase. The rule forbids mixing unrelated edits in the same round, since a movement in the score could then not be assigned to any one of them.